**Did our people suddenly start searching the web more in mid-November?**

*My chart of `web_search_count` from List User Activity steps up around November 17, 2026. Real behavior, or a data thing?*

A counting fix can explain the step. On November 23, 2026, a fix went live in the Claude Enterprise Analytics API's List User Activity endpoint. The top-level `web_search_count` hadn't counted every search tool that Claude uses in chats, so it missed some searches. With those included, the number can be higher, and most of the added searches come from Chat and Cowork unified.

The fix applied to data for November 17, 2026 (UTC) and later. Earlier days were not recounted, so your chart compares two counting methods. Values you had already pulled for November 17 onward can also change.